# Design note: the tool-call path in an MCP client

This note describes how a Model Context Protocol (MCP) client should treat a tool call from start to finish, based on specification version 2026-07-28. Unless marked otherwise, each behavior is at the SHOULD level.

**Before the request leaves.** The client shows the tool's inputs to the user before it calls the server. The purpose is to avoid data exfiltration, whether malicious or accidental. For sensitive operations, the client also prompts the user for confirmation.

**While the call runs.** The client applies a timeout to the tool call and logs tool usage for audit purposes.

**When a result arrives.** The client validates the result before it reaches the LLM. Validation of inputs against `inputSchema` and of outputs against `outputSchema`, the two JSON Schemas a tool can publish, follows the specification's `$ref` resolution requirements.

**When the call fails.** Two kinds of failure need different handling.

A tool execution error is a result with `isError: true`. The client should give it to the model so that self-correction is possible.

A protocol error is a standard JSON-RPC error about the request itself. It covers unknown tools, malformed requests that do not satisfy the CallToolRequest schema, and server errors:

```json
{
  "jsonrpc": "2.0",
  "id": 3,
  "error": {
    "code": -32602,
    "message": "Unknown tool: invalid_tool_name"
  }
}
```

Forwarding a protocol error to the model is optional, at the MAY level. A client is allowed to do it, but these errors are less likely to lead to successful recovery, since models are less likely to be able to fix problems in request structure.